Kenji organizes video calls between wine importers and growers in several countries. Each participant should be able to tell the captioning system which language they are speaking, and his developer needs a dropdown for it.

The Zoom plugin in anthropics/knowledge-work-plugins includes one in its React `LiveTranscription` example for the Zoom Video SDK for Web. Below a "Select Language" placeholder, the `<select>` offers six values of the `LiveTranscriptionLanguage` enum: English, Spanish, French, German, Chinese and Japanese. On change, the handler casts the selected value to the enum type, saves it in state and passes it to the transcription client.

```typescript
const handleLanguageChange = async (e: React.ChangeEvent<HTMLSelectElement>) => {
  const language = e.target.value as LiveTranscriptionLanguage;
  setSpeakingLanguage(language);
  await transcriptionClient.setSpeakingLanguage(language);
};

<option value={LiveTranscriptionLanguage.French}>French</option>
```

This sets the spoken language. Translation uses a separate call, `setTranslationLanguage()`.